**Stuck on an Argo CD release older than 3.1. How do I pin the Claude Enterprise MCP tunnel chart?**

Before Argo CD 3.1, you use a source with a `chart` field, and that kind of source accepts only a version, so you can't pin the chart by digest there. The pinning has to come from your registry.

Take the tunnel chart that you verified and copy it to a registry that you control and that has immutable tags. Point the Application's source at that copy and set the exact version. Because the tag can't be moved, the version keeps resolving to the verified chart. On Argo CD 3.1 or later, an `oci://` source with the digest in `targetRevision` does this directly.